`diagnostics` is an optional parameter for request-level diagnostics, available in the `params` of a request sent to the Claude API's beta `POST /v1/messages/batches` endpoint and typed `BetaDiagnosticsParam` or null. Supplying `previous_message_id` in it makes the response include `diagnostics.cache_miss_reason`, which explains any prompt-cache divergence from the prior request that the ID refers to.